**Don't let hard records vanish from a pipeline**

A pipeline that silently discards inputs it can't process loses exactly the ones that need attention. With Claude API structured outputs, an input may lack a value the schema demands, or fall outside what the schema can describe, and sending it once more might change nothing. Such a request should be logged or given to a person. The moment to do so comes when a resend has failed, the prompt and schema have been found to agree, and the stop reason (on models later than Claude 5.5) is still `schema_enforcement_failed`.